**Organization-level blocks in Claude Code**

Some Claude Code errors describe a state of the organization and not of the developer's machine. Three of them are worth telling apart, because each is lifted by a different person.

The first concerns subscription logins. When Claude Code prints `Your organization has disabled Claude subscription access for Claude Code · Use an Anthropic API key instead, or ask your admin to enable access`, the API is declining subscription logins for that Claude organization. Local settings, environment variables and CLI flags cannot turn the access back on.

The second concerns cloud scheduled tasks, which claude.ai calls either scheduled tasks or routines. The messages `Scheduled tasks are off for your organization.` and `Routines are off for your organization.` mean the same thing: the user can neither create nor run them. Again, no local setting, variable or flag enables them. The person to ask is a Team or Enterprise Owner, and the control is the toggle labeled **Scheduled tasks** under **Organization settings > Capabilities > Remote sessions** (claude.ai/admin-settings/capabilities).

The third has the longest recovery. `Claude Code has been disabled for your organization. Contact your organization administrator.` appears after an admin archives the Console organization's Claude Code workspace. Without that workspace, Claude Code cannot create an API key for a Console sign-in. An admin has to contact Anthropic support to get Claude Code turned back on, and the user then signs in again with the option that creates an API key. The first such sign-in produces a new Claude Code workspace that lacks the old spend limits and settings, which an admin must configure again.